Selling payroll software to businesses means that a demand generation manager cares most about what competitors run on LinkedIn and Google, though his director also keeps asking about TikTok. He needs to know whether one tool in Claude reaches all of those places.

The `ad-library` skill, included in the Ad Library by Markifact plugin for Claude, searches public ad libraries through Markifact. Its description says to use it for competitor ad research and names four libraries: the Meta Ad Library, which covers Facebook and Instagram; the Google Ads Transparency Center; the TikTok Ad Library; and the LinkedIn Ad Library. His two priorities map to the LinkedIn Ad Library and the Google Ads Transparency Center, and the director's question maps to the TikTok Ad Library, so the same skill is meant for all three.